**`user_profile_already_linked`: redirect or code exchange**

In Claude Platform OAuth linked billing (beta), `user_profile_already_linked` signals a clash with an existing connection, the record tying a customer's Claude organization to one of the app's user profiles. One route is the redirect URI: a person who returns to the app brings `error=user_profile_already_linked` along with the app's `state` value. The other is the token endpoint, which returns the error during the code exchange when the conflicting connection was made after the approval. No earlier warning exists, since the pushed authorization request succeeds regardless.